# Lab exercise: a plugin arrives halfway through a session

**Setup.** An agent runs on Claude Opus 5.6 (`claude-opus-5-6`) through the Claude API. The model has preserved thinking, so altering content that was already sent can invalidate its earlier thinking. Twenty turns in, the user connects a plugin. It offers two tools and a community-edited `CLAUDE.md` that the user wouldn't expect Claude to trust. A supervising process also has a handoff note to deliver after the current tool results.

**Task.** Decide how each item reaches Claude, then compare with the solution.

**Solution.**

*The tools.* Leave the `tools` parameter alone. Append a system message with a `tool_addition` block and send the beta header for that case. An MCP server connecting would be treated identically, and a tool is withdrawn with a `tool_removal` block.

*The file.* Its text may appear only in a `tool_result` block, and two routes achieve that. The first is to tell Claude to read `CLAUDE.md` with a tool, without quoting the file. The second is to write the call yourself: after the next user message, append an `assistant` message with a `tool_use` block, then a `user` message whose `tool_result` block holds the text. Repeat either route whenever the file changes.

*The handoff note.* Claude Opus 5.6 might ignore a decision or handoff note that follows tool results, so open the note with a line that introduces it.

**Variation.** Suppose the agent runs on Claude Sonnet 5.6 (`claude-sonnet-5-6`) and must report a total as a bare number. Claude Sonnet 5.6 might miscalculate unless the instruction precedes the question in the user message:

```json
{
  "role": "user",
  "content": [
    { "type": "text", "text": "Reply with only a number. How many items do the three orders contain in total?" }
  ]
}
```